A learning coordinator named Tomás tracks training sign-ups in a spreadsheet that colleagues update when they remember to. He asks a developer on his team to pull the real list for the whole organization into a weekly report written in Go.

The call that fits is in the Anthropic Go SDK's beta Academy resource: `client.Beta.Organization.Academy.Enrollments.List`. It takes a `context.Context` and an `anthropic.BetaOrganizationAcademyEnrollmentListParams` value, sends GET /v1/organizations/academy/enrollments, and returns `*pagination.PageCursor[anthropic.BetaAcademyEnrollment]`, a cursor-paginated page of enrollments, plus an error.

```go
var params anthropic.BetaOrganizationAcademyEnrollmentListParams
page, err := client.Beta.Organization.Academy.Enrollments.List(ctx, params)
if err != nil {
	return err
}
```

`List` is the only method on Academy enrollments, so the report can read them, but this resource offers no method to create, fetch singly, update or delete one.